Two prebuilt plugin directories sit in Lucía's container image: one from the platform group and one from her analytics team. She needs Claude Code to load from both and wants to know which one wins when they overlap.

Each directory is a plugin seed, a plugins directory populated at build time. Claude Code finds seeds through `CLAUDE_CODE_PLUGIN_SEED_DIR` in the container's environment. A single seed looks like `CLAUDE_CODE_PLUGIN_SEED_DIR=/opt/claude-seed`. Several seeds go in one value, with `:` between paths on Unix or `;` on Windows:

```bash
CLAUDE_CODE_PLUGIN_SEED_DIR=/opt/claude-seed:/opt/analytics-seed
```

Order settles overlaps. For a given marketplace (plugin catalog) or plugin cache, Claude Code uses the first seed that contains it. Lucía lists the platform seed first so that its copy is chosen whenever both have one.